A construction company mirrors its plugin inventory into an internal portal and removes entries when a deletion event arrives. Over time, the portal shows plugins that no longer exist.

The Plugins API for Claude Enterprise does not report deletions. A deleted plugin just stops appearing in the next list. The Compliance API Activity Feed covers only part of the gap, because no per-plugin event is emitted for a plugin removed by:

- a Git synchronization
- deleting its marketplace, which records one `marketplace_deleted` event
- deleting a member's account or the organization

The portal should periodically re-list everything with `GET /v1/organizations/plugins`, passing each `next_page` cursor as `page` until it is `null`. A short or empty page is not always the last. Any mirrored plugin missing from the complete list can then be removed.